If extra pixels were inserted above or beside an image's top-left corner, every coordinate would need an offset before scaling. Coordinates from the Claude API need none. To return to the original image, multiply x by the original width over the resized width, and y by the original height over the resized height. This per-axis linear rescale is sufficient because the padding Claude applies touches only the bottom and right edges, which leaves the origin unmoved.